While setting up a workspace for a video game's dialogue generator, a developer attached an encryption key he had made for testing. He now wants a different key, and assumes he can edit the Terraform configuration to swap it.

Both edits he might try are closed off. After a key is attached to an Anthropic workspace, it can be neither detached nor replaced. The second limit sits on `anthropic_external_key`, the Anthropic Terraform provider's resource for an encryption key: as soon as any workspace uses it, its `provider_config` can no longer be changed. He can't unhook the test key, and he can't rewrite that resource's `provider_config` to stand for another key.

The route to a different key is a new workspace created with that key. For the dialogue generator, that means a fresh workspace.